After moving to another continent, a freelance developer wants her weekday morning brief to arrive in her new local morning and to carry the right date. She runs it from the daily-brief quickstart, a scheduled deployment on Claude Managed Agents.

Two settings control this, and both are in `agents/daily-brief/deployment.md`. The cron, which is the schedule that starts each run, fires in the `timezone` set in that file. Separately, the deployment's first message, which forms the body of the same file, tells the agent which zone to use for dates.

Because one setting decides when the run starts and the other decides how the agent reckons dates, the quickstart's README says to change both together. She updates `timezone`, edits the zone named in the first message, and applies the file.